Moving an agent from `claude-opus-4-5-20251101` or `claude-opus-4-8` to `claude-opus-5-6` keeps on-demand tool discovery available, since all three support it. The same holds from `claude-sonnet-4-6` to `claude-sonnet-5-6`, and from `claude-haiku-4-5-20251001` to `claude-haiku-5-5`. `claude-fable-5-2` and `claude-mythos-5-2` are supported too. Each of these IDs, along with others, is listed for the Claude API feature that searches a tool catalog and loads only what is needed: the tool search tool.